A seed-catalog retailer runs its product-description writer on Claude Models on Google Cloud (Anthropic managed). The developer wants a nightly pull of organization events and has been hunting for an Anthropic key to request.

There is none to request: these organizations create neither a Compliance Access Key nor an Admin API key. The events come from the Activity Feed of the Compliance API, which has to be enabled first.

1. Someone with the `roles/claude.admin` IAM role opens the Claude Console from the Google Cloud console.
2. On the Compliance page, that person turns on the **Compliance API** toggle.

The nightly job then authenticates with Google Cloud credentials. It sends requests to the base URL without the workspace, with this path appended:

```
/v1/compliance/activities
```